A freight company runs a shipment-tracking MCP server inside its Kubernetes cluster, and the team wants an automated agent to call its tools. Their first idea was a home-made relay script that copies results back and forth.

MCP tunnels on Claude Platform, available in research preview by access request, fit this need. Once the tunnel stack is installed with the Anthropic Helm chart, an upstream MCP server (the team's own server behind the tunnel) can be attached to a Managed Agent or used in a Messages API request. Both paths use the same address form:

```
https://<route>.<your-tunnel-domain>/<path>
```

Here `<route>` is a key from `gateway.config.routes` in the chart's `values.yaml`, and `<path>` is whatever the upstream server serves at. The team can put that URL in a Managed Agent session for the agent, and use it in a Messages API request from other services.